Insurance claim letters arrive by the thousand at a small brokerage, and the developer sorting them keeps switching the whole pipeline back and forth. One week everything runs on the most capable model available, and the next week everything runs on the cheapest. She assumes that she has to pick one.

Claude Platform doesn't force that choice. A multimodel strategy pairs a lower-cost Claude model with a frontier model, so the same application uses both. The aim is to have most tokens billed at the lower rate.

To apply it, she chooses one of two common arrangements. An executor can do the sorting and escalate hard decisions to an advisor, or an orchestrator can delegate the bulk work to lower-cost workers. In either arrangement, two models share the job that she had been giving to one.